Info messages and debug messages are hidden when you create an Anthropic TypeScript SDK client and leave logging alone. You see only warnings and errors, because the starting log level is `'warn'`. One step up in verbosity, `'info'`, reveals the info messages, and the top step, `'debug'`, shows all four kinds of message. Stepping down, `'error'` drops the warnings and `'off'` drops log messages altogether, with deprecation warnings as the exception that can show at every level.

```typescript
const client = new Anthropic({
  logLevel: "info" // info messages, warnings and errors
});
```